**Q: What does the judge report back after planning a round in /math-proof:siege?**

In the math-proof plugin's siege skill, the judge ends each plan step by rewriting `DIR/notes.md` in the run directory and replying in under 150 words: concluded or not, how many query files, how many are attempt queries, and the target in one sentence. If it replaced, raised or came back to a goal, it adds a sentence starting "Goal change:", outside the 150 words. That sentence says which change occurred, the old and new goal, and any proved result with its ledger entry number and how many verify queries have certified it. For a raise, it also gives the full path of the answer files holding the proof.